**What are the real risks of letting Claude control apps in Claude Duet for Mac? I figure it's confined to the one window I approve.**

It isn't that contained. With computer use, a beta feature that's off by default, Claude can do anything the apps you allow can do, including changing or deleting files anywhere on your computer. It takes screenshots as it works, even if your Mac is locked, and saves them with your conversation.

What Claude sees on screen can also contain instructions meant to mislead it, which is called prompt injection. Claude can make mistakes, no safeguards are perfect, and some actions can't be undone.